Why would a research assistant built around Claude's web tools receive a code execution sandbox in its Claude API responses? The web tools' dynamic filtering relies on code execution, so a `container` can show up without the assistant calling code execution explicitly. For hand-written loop code, the thing to check is whether a response carried a container, not which tool was declared. Once one has, each subsequent request should resend the most recent `container.id` through the `container` parameter.